A ski resort's snow-report writer shares one HTTP helper across every cloud it calls, and that helper attaches beta opt-ins as request headers. The next deployment uses the Amazon Bedrock InvokeModel API, where the forecast analysis should run at `high` effort and the one-line social post at `low`.

Per-message effort (beta) handles that switch with an empty `system` message holding the new level, but Amazon Bedrock (`bedrock-runtime`) receives the opt-in differently from the other platforms. The value `mid-conversation-output-config-2026-07-01` belongs in the `anthropic_beta` array of the request body, in place of a header. These are the relevant body fields:

```json
{
  "anthropic_beta": ["mid-conversation-output-config-2026-07-01"],
  "output_config": {"effort": "high"},
  "messages": [
    {"role": "user", "content": "Analyze tonight's snowfall forecast."},
    {"role": "assistant", "content": "Expect heavy snow above the mid-station."},
    {"role": "system", "content": [], "output_config": {"effort": "low"}},
    {"role": "user", "content": "Turn that into one line."}
  ]
}
```

The helper needs a branch for this route, and the model must be one of the six listed there, such as Claude Opus 5.5.